Cache hits and refreshes in Claude API prompt caching are priced as a fraction of base input, and the fraction varies by model. Claude Fable 5.2, Claude Mythos 5.2, Claude Fable 5.1 and Claude Mythos 5.1 use 0.025x. Claude Opus 5.6, Claude Opus 5.5, Claude Sonnet 5.6 and Claude Sonnet 5.5 use 0.05x. All other models use the standard 0.1x multiplier.